On the map of the `claude-security --tui` view, part of the Claude Security plugin for Claude Code, a colored label is read by its letter as well as its color. An orange label with a `C` number marks a confirmed candidate. A label with an `F` number marks a finding, and its color gives the level: red for critical, orange for high, yellow for medium and blue for low.